Ultra and Max, two of Anthropic's Claude subscription plans, share three inclusions according to the Claude changelog of October 30, 2026. Each comes with Claude Code, each gives priority access to new models and features, and each includes monthly API credits. Ultra is the plan formerly named Max 20x, and Max is the $100-a-month plan.